**Q: As I understand it, Stripe saw happier engineers after rolling out AI coding tools but couldn't credit the gain to Claude Code specifically. Correct?**

Correct. Anthropic's customer case study on Stripe says engineers reported higher satisfaction with their tooling, and that the team had not isolated metrics attributable to any single AI assistant. Stripe had six different coding assistants enabled at the time, and Claude Code was one of them. The case study describes the signals as positive across the board. Scott MacVicar, who leads Stripe's developer infrastructure team, summed up the mood informally: "Sentiment's up. People like it. The vibes are good."